**Q: I've sized plenty of workloads on the back of an envelope. How far off could a token guess for a Claude app eval really be? Twenty percent?**

**A:** Far more than that: token-count guesses for an eval of a Claude application are routinely off by 3-10×. Experience with rough sizing does not make a guessed figure safe to quote. Any cost estimate has to be grounded in at least one measured run, which means executing the app on real eval inputs and reading the token counts reported in `usage`. That run is a paid call, so get an explicit OK from the eval's owner before starting it.